**Pressing Ctrl+C in the middle of a job**

A wedding planner's assistant app has an agent that keeps notes on vendors. During testing, the developer stops the Python process abruptly whenever he edits code, and he worries about notes changed by the job in progress.

With a Python `EnvironmentWorker` for self-hosted Claude Managed Agents (beta), the graceful shutdown is to cancel the worker's task rather than kill the process. Cancellation lets the worker stop its in-flight work item and upload changed memory files before exiting. Inside the async function where `worker` is the `EnvironmentWorker`, with `asyncio`, `contextlib` and `signal` imported:

```python
task = asyncio.create_task(worker.run())
loop = asyncio.get_running_loop()
for signum in (signal.SIGINT, signal.SIGTERM):
    loop.add_signal_handler(signum, task.cancel)
with contextlib.suppress(asyncio.CancelledError):
    await task
```

SIGINT and SIGTERM now both call `task.cancel`. The `contextlib.suppress(asyncio.CancelledError)` block absorbs the cancellation error while the program awaits the task.